When a deployment goes wrong, Anthropic's sample `enterprise-devops` Claude Code plugin describes four steps for recovery: detect the failure conditions, execute the rollback plan, restore the previous state, and notify stakeholders. These steps are conditional, labeled "(if needed)", and are listed after Planning, Validation, Execution and Verification. They form the Rollback phase, the fifth in the example deployment-orchestrator agent's process.